**Finding code in a huge repository without filling the conversation**

Lena inherited a billing system with thousands of files. Asking Claude Code where refunds were calculated meant a lot of searching, and she worried that the search would use up context, the room a conversation has for its material. Her workaround was to hunt for the files herself and name them in her prompt.

The Explore subagent was made for this job. A subagent is a helper agent that handles part of the work for the main conversation. Claude Code 2.0.17 (October 15, 2025) introduced Explore, powered by Haiku, to search through the codebase efficiently and save context.

With 2.0.17, Lena had a built-in alternative to locating files by hand before asking about refunds. The command `claude --version` shows whether her installation is recent enough.